# Troubleshooting: no MCP task row in VS Code or the desktop app

**Symptom.** In the Claude Code VS Code extension or a local desktop app session, Claude calls an MCP tool that should start an MCP task (a long job that the MCP server runs itself). No row shows up while Claude waits on the call, or the tool fails.

**Where the row belongs.** Look in `/tasks` in VS Code or in the **Background tasks** pane of the desktop app. Once the server has accepted the job, those views let you see the task or stop it.

**Baseline.** Both apps need Claude Code v2.1.331 or later and a session that fetches feature flags. With a claude.ai connector in the desktop app, Claude Desktop must also be v18.57950.2 or later.

**Check 1: environment variables.** Either of these settings can be the cause:

- `CLAUDE_CODE_MCP_AUTO_BACKGROUND_MS` at `0`
- `CLAUDE_CODE_DISABLE_MCP_TASK_BACKGROUND` at `1`

Delete the variable where it is set, for example under `env` in `settings.json`, and then start a new session.

**Check 2: the Claude Code version.** Look up the version in VS Code or the desktop app. If it is older than v2.1.331, update the extension or the app and open a new session. The newest update may still carry an earlier version. If so, work from a terminal session until an update delivers v2.1.331 or later.

**Check 3: the first session after an update.** MCP tasks can be absent from that session, so start another one.

**If all three checks pass.** Move to a terminal session when the call still doesn't turn into a task. If it fails to become one there too, review the general conditions that a call must meet to become an MCP task.